**Q: What logistics should a quote request spell out for replying? And if one bidder asks me a technical question, can I just answer them privately?**

A: The bid-comparability reference in Claude for Manufacturing's supplier-quote-request skill calls this the response schedule, and it has three parts: a due date for the response, who to send it to and how, and a named contact for technical questions. On your second question, the guidance points the other way. The named contact should come with a note that answers given to one bidder will be shared with all of them. The reference gives two grounds for this: it is fair, and it is the thing that stops a scope drift nobody sees.